# Who owns what: a briefing for a Claude Desktop on 3P migration team

Moving from Claude Enterprise to Claude Desktop on 3P, the desktop app running on a third-party provider such as Google Cloud's Agent Platform, shifts responsibility for the cloud account, device configuration, cost controls, and monitoring to your organization. The planning phase therefore names a single owner for each of five areas: cloud account, device management, identity, network, and communications and training.

**What the team lists first.** Owners need to know what exists today: the users, shared projects, organization-provided skills, and connectors in the Claude Enterprise organization, along with its access programs, restricted models, and custom roles. They also count Claude Code CLI users and record which server-managed settings, cloud sessions, and claude.ai connectors those developers depend on.

**What the team decides from that list.** Each restricted model or access program can be turned on for the cloud account, kept alive on some remaining Claude Enterprise seats, or dropped. An organization holding an access program grant links its cloud account in the Verification Portal and turns on access, and that step has a lead time to allow for.

**What gets built, grouped by area:**

- *Cloud account:* models enabled or deployed, the inference role granted, and sufficient quota requested. Budget alerts and cost attribution must be active before the first user signs in.
- *Identity:* the identity provider connected to the cloud provider, with sign-in tested by a small group.
- *Device management:* the configuration, made in the Enterprise Admin Console or built in the app and exported for MDM. The app is allowed in endpoint security tools by its signing identity.
- *Network:* the required hosts opened.